# Worked example: splitting a 60-word script for Seedance 2.0

The QuickDesign skill, a Claude Code plugin in the anthropics/claude-plugins-community repository, works through a 60-word script to show how a long narration becomes several Seedance 2.0 clips, called segments.

**Total length.** When speech needs more than 15 seconds, the skill uses two formulas:

```
total_seconds = ceil(total_words / 2)
segment_count = ceil(total_seconds / 15)
```

Sixty words give 30 seconds of speech, and 30 divided by 15 gives two segments as a starting count.

**First split.** Words are distributed at sentence or beat boundaries, never mid-sentence. Here the boundary yields 28 words and 32 words.

**Sizing each part.** Every segment gets its own tight duration: its word count divided by 2 and rounded up, which reflects about 2 words per second as a natural pace (the skill notes that 2.5 is faster yet still natural). Anything under 4 seconds is bumped to 4, and anything over 15 seconds has to be split in two at a sentence boundary. The 28-word part needs 14s and fits. The 32-word part would need 16s, which exceeds the limit, so it is re-split into two parts of 16 words each.

**Result.**

| Segment | Words | Duration | Credits |
|---|---|---|---|
| 1 | 28 | 14s | 560 |
| 2 | 16 | 8s | 320 |
| 3 | 16 | 8s | 320 |

The three segments add up to 30s and 1200 credits. Rounding each of them to 15s would cost 1800 credits, so the tight plan saves 600. The example ends with three segments even though the formula gave two, because the sentence boundary left one part too long.